Where do you find the pool that a Claude Tag channel is tied to, so your Terraform configuration can match it? Read the one-channel or one-workspace data source: the attribute `settings.environment_id` holds the stored value. If that value belongs to a restricted runner pool, copy it into the resource's settings, next to every other setting that you want to keep:

```hcl
settings = {
  environment_id = "ccpool_..."
  # other settings to keep
}
```

The argument that must name the pool is `environment_id`, and the ID starts with `ccpool_`. The Claude Tag API is a beta limited to Claude Enterprise organizations.